**Priority Tier and the cost endpoints**

Priority Tier costs follow a different billing model, and they do not appear in the cost endpoints of Anthropic's Usage & Cost Admin API. A query to `cost_report` returns financial data without them. Any finance report, budget summary or chargeback calculation built on those endpoints therefore leaves out what an organization pays for Priority Tier.